**Holding a modifier key during a click**

Extending a selection with shift+click takes a single call, with an input like this:

```json
{ "coordinate": [500, 300], "text": "shift" }
```

The modifier stays down only while that click (or scroll) lasts, which separates it from the timed `hold_key` action. Accepted modifiers are `shift`, `ctrl`, `alt`, `super` for the Command or Windows key, and combinations such as `ctrl+shift`. Both fields are optional, and leaving out `coordinate` clicks wherever the cursor is. These `text` and `coordinate` inputs apply to `left_click`, `right_click`, `middle_click`, `double_click` and `triple_click` in Claude's computer use toolset, `computer_toolset_20260801`.